# How to place Claude Code credential entries so that they keep applying

This procedure keeps `~/.pgpass` and `GITHUB_TOKEN` away from commands in Claude Code's Bash sandbox, including in sessions that exclude a settings source.

**1. Write the entries.** Mode `deny` hides the file's contents and strips the variable from the environment of sandboxed commands.

```json
{
  "sandbox": {
    "credentials": {
      "files": [{ "path": "~/.pgpass", "mode": "deny" }],
      "envVars": [{ "name": "GITHUB_TOKEN", "mode": "deny" }]
    }
  }
}
```

**2. Choose the file.** Any settings file can hold `sandbox.credentials`. If you later switch to mode `mask`, which shows commands a placeholder while the sandbox proxy sends the real value, use user settings, managed settings or the `--settings` flag. Those three are also the only places where `allowPlaintextInject`, `awsPairs` and `sigv4` are honored, and `preset` has its own scope.

**3. Check how sessions are launched.** When `--setting-sources` excludes project settings (`.claude/settings.json`) or local settings (`.claude/settings.local.json`), every credential entry from the excluded file stops applying. Excluding user settings (`~/.claude/settings.json`) has a partial effect:

- Both `deny` entries above continue to apply.
- A masked file becomes a blocked read.
- A masked variable loses its mask, and commands get the real value.

Keeping these two `deny` entries in user settings therefore protects both secrets even when that source is excluded.

**4. Check filesystem isolation.** With `sandbox.filesystem.disabled` in effect, the `deny` on `~/.pgpass` is not enforced, because file denial is part of the filesystem layer. The `GITHUB_TOKEN` entry in `envVars` still works.